CallMeMCP Phone, a plugin in the Claude marketplace, includes two items whose names differ only in capitalization. The first, Callmemcp, connects to callmemcp.com. The second, callmemcp in lowercase, uses the callmemcp MCP tools to call or text the user's own phone through CallMeMCP.